MVB Bank's process improvement reviews became much shorter once the bank brought Claude into them. According to Anthropic's case study on MVB Bank, a review that used to take 40 hours now takes 2 hours. The case study draws two consequences from the change: each new automation starts sooner, and each one builds on assets that the bank already governs.